`sweep_report.html` is a self-contained file that Anthropic's eval-audit-and-sweep skill has Claude emit in addition to the sweep's PNG plots. It holds the per-cell data table, with a cell being one model, thinking and effort combination, plus the three plots inlined as base64 images. The skill calls the change small: write each figure to an `io.BytesIO` buffer, encode it with `base64.b64encode`, and drop the result into an image tag.

```html
<img src="data:image/png;base64,...">
```

The stated reason is that terminal image rendering is unreliable across harnesses and clients.